The shared top-level `system` prompt is where per-model instructions go when a route on the Claude API switches models inside a tool loop. Claude Sonnet 5.5 can ignore appended `role: "system"` messages in that setting, so the usual method of appending instructions is unreliable there. Put each model's instructions in the one `system` prompt, labeled by model. Because the models then receive the same text, the preserved-thinking prefix check, which compares earlier content, sees no per-model difference.